A six-person design team wants to try Claude on their company's AWS account next week, and Priya, their IT administrator, has no time to install anything on their laptops. For a single-team proof of concept, Claude Desktop on 3P with Amazon Bedrock can use a bearer token, which is an Amazon Bedrock API key. No per-device preparation is required. Priya generates the key in the Amazon Bedrock console and places it in the managed configuration as `inferenceBedrockBearerToken`.

Creating the key is not enough on its own. The IAM principal underlying the key must be allowed the `bedrock:CallWithBearerToken` action. Without that permission, requests return an authorization error even though the key was created. The token is also a long-lived shared secret, so it gives no per-user identity in CloudTrail and isn't recommended for a broad rollout.